When a meeting ends, a Zoom Meeting SDK Custom UI app on Windows releases what it created. The example in the partner-built Zoom plugin of anthropics/knowledge-work-plugins makes five calls in sequence:

```cpp
pVideoContainer->DestroyAllVideoElement();
pCustomUIMgr->DestroyVideoContainer(pVideoContainer);
pCustomUIMgr->DestroyShareRender(pShareRender);
DestroyCustomizedUIMgr(pCustomUIMgr);
DestroyWindow(hMyWindow);
```

The listing above omits the guards. In the full code, the container, share render, manager and window handle are each tested for null before use and reset to `nullptr` once destroyed. The window goes last. All of these steps are gathered in one function named `Cleanup()`.